The `tool` and `input` fields of a Claude Code MCP tool hook name the MCP tool to call and the arguments passed to it, so they are one place to fix a hook that keeps failing because the tool's answer is too large. Changing either one so that the answer comes back smaller addresses the error. The other option is on the server side: make the tool return less data.